A data engineer defined a new profile for her team's agent. Every time the agent asks for access to another host, the request comes back rejected with `proposals_disabled`.

In the `openshell-policy/` demo of Anthropic's `claude-quickstarts` repository, such a request is a proposal, a network rule the agent proposes for its sandbox. Proposals are rejected this way when `profiles.<name>.proposals` is off in `agentpolicy.yaml`. Off is the default for a profile not listed, and only the demo's `hello` profile has it on.

A different block involves the profile's `revoked.txt`. A host and port listed there was taken away by a person or by `shrink`. A proposal for it is escalated with code `revoked`, and `promote` skips the grant, saying it `is in revoked.txt`. Deleting the line gives the access back, and that decision belongs to the user.